Claude Sonnet 3.5, then Sonnet 3.7, then Sonnet 4 were each big step-ups, in the view of Cursor co-founder Michael Truell. He told Anthropic that these models improved in intelligence and also in the UX (user experience) of the model, its personality and its ability to write clean code. Truell ranked one gain above the others: "the ability to take action and take on whole tasks instead of just answering queries."